Before estimating a project, a contractor for a museum group needs to know whether she can manage Claude's Slack settings from code and shield them from staff edits.

The Claude Tag API does the managing, and its read-only mode refuses certain manual changes in claude.ai and Slack. Three conditions belong in her estimate. First, only Claude Enterprise organizations can use the API, so she has to confirm that the museum group is one. Second, the API has beta status. Third, it uses this beta header value:

```
experimental-claude-tag-2026-10-21
```

She should also tell the client that the protection is partial. Read-only mode refuses some manual edits, such as switching Claude on or off (`enabled`), and allows others, such as changing the reply mode (`reply_mode`).